Before sending Claude a request, think about where you would have asked a person for the same thing. That one habit settles placement in Claude Tag, because Claude sits in the workspace like any other teammate. Work meant for you alone points to a DM, work for one group points to that group's private channel, and work the team could use points to a public channel.